**The `advisor` setting**

`advisor` is a setting in the `multiagent` block of a Claude Managed Agents (beta) agent definition. It gives the session's primary thread, the session-level event stream where the session's agent reports, an advisor model to consult mid-turn:

```json
"advisor": {"type": "enabled", "model": "<model id>"}
```

The advisor is not an entry in a `predefined_agents` list. Advisor models are not available on Amazon Bedrock.